Seven sales skills rely on a single connection to `mcp.humantic.ai`. They cover reading one buyer (`buyer-read`), preparing for a meeting (`meeting-prep`), planning an account pursuit (`pursuit-plan`), choosing whom to work this week (`prospecting`), writing email (`sales-email`), mapping a deal's deciders (`buying-committee`) and finding more for existing customers to buy (`expansion-play`). Both the connector and these skills are included in the Humantic AI plugin for Claude.